Every Monday, Tomás, an office manager at an architecture practice, hunts for the right SharePoint site by hand, then works through the emails he flagged and marks them read. His firm runs Claude Desktop as a third-party (3P) deployment.

The built-in Microsoft 365 connector in Claude Desktop fits this routine. Version 19.39161.1 (2026-12-17) gave the connector three abilities on third-party deployments: finding SharePoint sites with the `sharepoint_find_site` tool, searching for flagged email, and marking email read or unread. Marking mail carried a condition: the connector's `scope` has to include `Mail.ReadWrite`, so Tomás should confirm that before he asks Claude to clear his unread messages.

The release came with a side effect. Nine of the connector's tools asked for permission again even after an earlier "Always allow", and this included scheduled tasks, so Tomás can expect fresh permission requests from tools he had already approved.